**Does an allowed host get the secret everywhere in the request?**

*My assumption: once a host is in `allowed_hosts` on my Claude Managed Agents environment-variable credential, the secret gets filled in wherever the placeholder appears. Correct?*

That assumption misses a second, independent setting. On an `environment_variable` vault credential, `networking.allowed_hosts` scopes which hosts a substituted request can target. `injection_location` scopes which parts of the request, header or body, receive the secret, and it applies across all of those hosts.

```json
"networking": { "type": "limited", "allowed_hosts": ["api.notion.com"] },
"injection_location": { "header": true, "body": false }
```

Here, `api.notion.com` is the only eligible destination, and headers are the only eligible location. Adding another host to the list would extend header substitution to that host while body substitution stayed off for both.